# A Planning Conversation About Packages and Clients for Claude in C#

Two engineers are preparing the dependency list for a C# application that uses the official Anthropic SDK.

**Priya:** Our prototype starts with `using Anthropic;`. What does that line give us?

**Tomás:** The root namespace. `AnthropicClient` is defined there, together with the top-level options.

**Priya:** Another group wants to reach Claude through Vertex. Is their client in that namespace too?

**Tomás:** No. Platform clients are distributed as separate NuGet packages, so they add a dependency. For Vertex the class is `AnthropicVertexClient`, in `Anthropic.Vertex`.

**Priya:** And the other platforms?

**Tomás:** There are three more. `Anthropic.Foundry` has `AnthropicFoundryClient`, `Anthropic.Aws` has `AnthropicAwsClient`, and `Anthropic.Bedrock` has `AnthropicBedrockMantleClient`. Watch that last name, because it includes the word "Mantle" and breaks the pattern of the others.

**Priya:** Separate question. Part of our codebase is written against `IChatClient` from Microsoft.Extensions.AI. Does the Anthropic C# SDK work with that interface?

**Tomás:** It does. The SDK supports `IChatClient` integration, and function invocation is part of it.

**Priya:** Last item: the prototype will use the Files API. Where do we look?

**Tomás:** The entry point is `client.Files`, and the types are in `Anthropic.Models.Files`. The prototype's imports begin like this:

```csharp
using Anthropic;               // AnthropicClient
using Anthropic.Models.Files;  // Files API types used with client.Files
```